**Do Claude batches fall under zero data retention?**

*I've been assuming zero data retention covers any Claude endpoint I call, batches included. They're just Messages requests in bulk, right?*

That assumption is wrong for batches. The Message Batches API (`/v1/messages/batches`) is not eligible for zero data retention (ZDR). The contents are Messages requests, but the processing is asynchronous: you submit now and collect results later, so inputs and outputs have to be stored on the server in between. Request and response data is kept for up to 29 days after the batch is created.

You can remove a batch yourself before that period ends by calling `DELETE /v1/messages/batches/{batch_id}` once it has been processed. The endpoint's ZDR status remains not eligible regardless.